A threshold and a retention count are not written as bare numbers when tuning how the Claude API clears tool results. Each number is paired with its unit in an object. "Start once the prompt exceeds 30,000 input tokens" becomes `{"type": "input_tokens", "value": 30000}`, and "leave 3 tool uses after clearing" becomes `{"type": "tool_uses", "value": 3}`. The first object is the value of `trigger` and the second is the value of `keep`. Both are options of `clear_tool_uses_20250919`, the tool result clearing strategy in beta context editing (header `context-management-2025-06-27`).